# Interview notes: a security reviewer asks about an MCP tunnel install

A reviewer met the engineer deploying a Claude Enterprise MCP tunnel with Helm and the "Setup token" option, in which a setup component creates the certificate authority (CA) and the proxy's server certificate and adds the CA through the tunnel certificate API (in beta).

**Is the standard procedure final?** No. Following the chart steps gives a reference deployment, and we are the ones responsible for adapting it to our security requirements.

**How does the setup token reach the cluster?** It's pasted at a prompt and piped through standard input into the `setup-token` key of the `tunnel-setup` Secret, once any previous Secret of that name is gone:

```bash
kubectl -n mcp-tunnel delete secret tunnel-setup --ignore-not-found
(
  printf 'Setup token: '; read -rs TOKEN; echo
  [ -n "$TOKEN" ] && printf %s "$TOKEN" |
    kubectl -n mcp-tunnel create secret generic tunnel-setup \
      --from-file=setup-token=/dev/stdin
)
```

The output `secret/tunnel-setup created` confirms it.

**Who can read the CA key?** Anyone able to read Secrets in the namespace. Setup writes its CA and the server certificate to the `mcp-tunnel` Secret.

**Would "Your own CA" hide the key?** It wouldn't. The key would sit in the `tunnel-ca` Secret with the same readers (or in `data/` on Docker Compose), so the company CA has to stay out of the deployment.

**What if the key must remain outside?** "Your own server certificate" fits that case, and its CA still has to be dedicated to the tunnel. A person holding a connect token who can obtain a certificate for our tunnel domain from that CA can impersonate our proxy.